Turning an artifact "from a D into an A+" is how one Claude marketplace listing describes pre-send feedback on documents. Before sharing, the user receives a score along with targeted suggestions on design, content and storyline. The grading phrase is the listing's own claim, and the plugin that offers this feedback is Docfarm, which also hosts and shares the documents.